Two things have to be present in a Messages API request before an app can read the notes that a supported model, such as Claude Fable 5.2, writes between tool calls. One is a display value, and the other is a beta name, which is needed because the display setting is still in beta. The beta goes with every request, not only the first one in a conversation. The display value is `"updates"`, set in `thinking.display`, and the beta is `thinking-display-updates-2026-08-18`. Together they show the Claude Platform feature called progress updates.